The owner of a landscaping company sees a surprisingly low expense figure for the quarter. It could mean a lean quarter, or it could mean some records never came through, and he cannot tell which from the number alone.

Anthropic's Small Business plugin for Claude gives its skills a test for this moment in the file "Absent is not zero." The core rule reads: "Before reporting any figure, ask what would make it look like this if the business were fine, and what would make it look like this if the data were broken. If you cannot tell the two apart, say so instead of picking one."

Applied here, the skill sets out both explanations. If nothing in the records separates them, the file directs it to tell the owner that the figure is uncertain rather than present either reading as settled.